**Q: Where do I turn on the more frequent builds in Claude Desktop?**

Open the Claude Desktop app's settings, go to the System page, and choose Latest in the Release channel menu. Latest is the opt-in channel, announced by Anthropic on November 17, 2026, that delivers more frequent builds with fixes and improvements ahead of Stable, the default. The channel is offered in Claude for Mac and Claude for Windows, but not on Microsoft Store installs or on computers where IT has set a Claude policy. Before changing the setting, keep in mind Anthropic's warning that Latest builds can be less reliable.